**Applying a change to an MCP tunnel in Claude Enterprise**

Applying a change is the procedure that deploys edited values or config files to an MCP tunnel stack that is already running in Claude Enterprise. Its aim is to interrupt as few calls as possible during the rollout. The shutdown behavior of the tunnel client supports this aim: once a tunnel client begins to stop, it accepts no new requests, and the calls that it already has open get up to 60 seconds to end.